Residents use a civic app to question Claude about long city council minutes, and the Python developer wants each follow-up checked against the previous call for anything that spoils prompt caching. Cache diagnostics does this through a `diagnostics` argument on `client.beta.messages.create(...)` or `client.beta.messages.stream(...)`, placed alongside `cache_control={"type": "ephemeral"}`, which enables prompt caching.

Here `r1` is the first response, requested with `diagnostics={"previous_message_id": None}`. The second turn keeps the same `model` and `system`, resends the earlier messages and adds the new one:

```python
r2 = client.beta.messages.create(
    model="claude-opus-5-6",
    max_tokens=1024,
    cache_control={"type": "ephemeral"},
    system=SYSTEM,
    messages=[
        {"role": "user", "content": "Summarize item 1."},
        {"role": "assistant", "content": r1.content},
        {"role": "user", "content": "Now summarize item 2."},
    ],
    diagnostics={"previous_message_id": r1.id},
)
```

The Claude API compares this request with the one that produced `r1` and returns its finding in `r2.diagnostics`.